**Two routes from a score to its conversation**

A reviewer of an eval built with `/claude-api build-eval` needs to get from a grade to the exchange that earned it, and the route depends on the version of `report.html`. If each case's row offers a link to a trace file, it is the lite report, and opening two or three traces shows the exchanges. The other version sets the judge's reasoning and grade beside the system prompt, all tool calls with their results and the model's response. That display is the Transcripts tab of the full viewer.